**`request-id` and `x-request-id` in linked billing**

`request-id` and `x-request-id` are the headers that carry the request ID of a refused linked billing request (Claude Platform OAuth, beta).

| Response | Header |
| --- | --- |
| `/v1/messages` | `request-id` |
| `/v1/chat/completions` | `x-request-id` |
| `401` for an access token, either endpoint | `request-id` |

That `401` also takes the `/v1/messages` error form on both endpoints. Log the ID for every refusal from the Claude API, together with the entire `error.message`.